The Claude Code setting `agentPushNotifEnabled`, which allows Claude to send push notifications to your phone when it decides one is worthwhile, has a matching row in the `/config` menu. That row is labeled **Push when Claude decides**, so look for that wording instead of the key name. Claude Code shows the row only while feature-flag fetching is on.